PayPal is the subject of a Claude customer case study titled "Scaling AI for over 12K employees." The company operates one of the world's largest digital payments networks, which serves hundreds of millions of consumers and merchants. Because PayPal is a globally regulated financial institution, the technology that it builds and ships has to meet a heightened, complex set of compliance requirements.